**Q: I never made a deal-context.md file for this acquisition. I assume integration-management's `--init` just fails without it?**

No, it creates the file. In the corporate-legal plugin of Anthropic's claude-for-legal repository, the integration-management skill, a post-closing M&A tracker, begins `--init` by telling Claude to read this path:

```
~/.claude/plugins/config/claude-for-legal/corporate-legal/deals/[code]/deal-context.md
```

If nothing is there, Claude is instructed to ask you for five things: the deal code name, the target company, the close date, the deal lead and outside counsel. It then writes those answers to `deal-context.md`. Where the file already exists, Claude simply loads the deal context from it.